# Same name or new name? Parameter types for the beta Models methods

The Models methods of the Claude SDKs list and retrieve model information. In SDK versions for API version `2026-10-21`, only the beta variants of these methods accept beta names for the request headers. The non-beta variants lose `betas`, which is spelled `Betas` in C# and Go and set with `.addBeta()` in Java. The typed SDKs differ in how much of a call must change.

TypeScript needs only a longer path. `Anthropic.ModelRetrieveParams` and `Anthropic.ModelListParams` have no `betas` property, and an object literal goes to the beta client unchanged:

```typescript
const page = await client.beta.models.list({ betas: [beta] });
```

Go uses a differently named struct. `ModelGetParams` and `ModelListParams` lack `Betas`, and the list call takes `BetaModelListParams`:

```go
page, err := client.Beta.Models.List(ctx, anthropic.BetaModelListParams{
	Betas: []anthropic.AnthropicBeta{beta},
})
```

C# and Java keep the class names `ModelRetrieveParams` and `ModelListParams` and relocate them, so the import line decides which class you get. In C#, `Anthropic.Models.Models` gives way to `Anthropic.Models.Beta.Models`:

```csharp
using Anthropic.Models.Beta.Models;

var page = await client.Beta.Models.List(new ModelListParams { Betas = [beta] });
```

In Java, `com.anthropic.models.models` gives way to `com.anthropic.models.beta.models`:

```java
import com.anthropic.models.beta.models.ModelListPage;
import com.anthropic.models.beta.models.ModelListParams;

ModelListPage page = client.beta().models().list(ModelListParams.builder()
    .addBeta(beta)
    .build());
```

Results change type as well. Code that declared `ModelInfo` for the non-beta methods receives `BetaModelInfo` from the beta ones.